**Briefing: Claude Mythos 5 in Claude Security, August 21, 2026**

Anthropic's changelog on claude.com carried an entry dated August 21, 2026 under the title "Claude Mythos 5 is now available in Claude Security." The entry was tagged Beta and filed under the Security department and the Enterprise account type.

*What became available.* As of that date, security teams on Claude Enterprise plans could use the Claude Mythos 5 model inside Claude Security, an Anthropic product. Two qualifiers came with the release: the plan had to be Claude Enterprise, and the offering was in public beta.

*What was still to come.* Anthropic also said that Mythos 5 was "coming soon to partners' cyber defense tools." The reason it gave was practical: "so teams can work where they already do." On August 21, 2026, this was a statement about the future, separate from the Claude Security release that was already open to Enterprise security teams.

*Funding.* The same entry went beyond product access. Anthropic said it was launching a $35M fund, and it described the fund's purpose as helping to secure open-source software.

A reader summarizing the announcement for colleagues should keep the tenses apart. Access to Claude Mythos 5 in Claude Security was described as available "now," the partner tools were "coming soon," and the $35M open-source fund was something Anthropic said it was launching.